A plain-language request and a board URL are what a Claude Code user supplies to get work done on a Miro board, provided the Miro workspace has already been connected. The appropriate skill is loaded automatically in response to the request. Behind this flow is the Miro plugin, which takes care of authentication, permissions and board formatting on its own.